With version display switched on, a developer at an event-ticketing startup spots something odd in the Amazon S3 bucket linked to the company's Claude workspace. Objects that Anthropic deleted yesterday still have an older copy underneath.

Nothing has failed. A customer-owned bucket for Enterprise Frontier Safeguards (EFS), which is in beta on Claude Platform, keeps versions. When Anthropic's maintenance role deletes an object, the only immediate result is a delete marker, and the old version remains.

Permanent removal is the job of the bucket's lifecycle rules. They delete each old version for good at least 3 days later, and afterward they remove the delete marker too. The developer doesn't need a purge script, and shouldn't add an expiry rule to speed things up, because a lifecycle rule that expires or archives objects makes the bucket fail **Test setup** and Anthropic's daily check.